**Q: What's on page 1 of the Risk Assessment Document from Anthropic's Bio-Research plugin, and how do I read the scores?**

Page 1 holds the Assumption Analysis Table, with one row per assumption in this template:

| Assumption | Type | Risk | Time | Notes |
|---|---|---|---|---|
| [Assumption 1] | Bio/Tech | 1-5 | X mo | [Rationale for score] |

Bio means biological reality and Tech means technical capability. Risk runs from 1 (very likely) to 5 (very unlikely), so a higher number is worse. Time is the time to test, in months.

Below the table, the risk assessment skill's summary gives total assumptions, high-risk (4-5) assumptions, late high-risk assumptions (>18 months), the critical path (the chain of dependent assumptions), and an overall Green/Yellow/Red light assessment with an explanation.